The Exclusions section of `preferences.example.md`, the template in the daily-brief quickstart at `managed-agents/daily-brief` in anthropics/claude-quickstarts, names material that the scheduled agent should pass over when it prepares its weekday Slack brief:

```markdown
## Exclusions

- Skip bot messages, dependabot pull requests, and anything in a thread the reader already replied to.
```

"The reader" here means the person the brief is written for, whom the same file identifies by name, Slack user ID and GitHub login.